**New to this. I set a proxy auth flag on our Claude Code self-hosted runner, and some proxy environment variables have vanished inside sessions. What happened to them?**

The runner adjusts them on purpose. With `--proxy-authorization-command` or `--proxy-authorization-file` set (Claude Code v2.1.238 or later), it runs a local forward proxy, called the listener, that adds the `Proxy-Authorization` header, and a session can reach your egress proxy only through it.

In each session's environment the runner makes three changes:

* It deletes `ALL_PROXY`.
* It deletes any spelling of `HTTPS_PROXY` or `HTTP_PROXY` that you didn't set yourself.
* It pins `NO_PROXY` to the value the runner itself has.

The proxy variable you did set stays, rewritten to point at the listener. Self-hosted environments are in public beta on Team and Enterprise plans.